A freelancer delivers the same materials-science literature reviewer to two labs, each running it under its own organization. The original specification asked for "mythos preview", and the freelancer needs one current model ID per lab.

On Claude Platform, "mythos preview" resolves to Claude Mythos 5.2, `claude-mythos-5-2`, which is the successor to `claude-mythos-preview`. The preview model is deprecated on the Claude API, with its retirement date still to be announced.

Access decides the rest. Claude Mythos 5.2 is restricted to verified organizations, and an organization that is not verified uses Claude Fable 5.2, `claude-fable-5-2`. One lab is verified and the other is not, so the freelancer adds a per-lab setting in Python:

```python
def pick_model(org_is_verified):
    return "claude-mythos-5-2" if org_is_verified else "claude-fable-5-2"
```

The `org_is_verified` flag is the app's own configuration value, set by each lab.